An administrator at a publishing house wants to give a web developer coding access. She opens the dropdown under **Tier** in Organization settings > Members and finds "Chat," but no option that includes Claude Code.

On legacy Claude Enterprise plans with Chat and Chat + Claude Code seat types, that dropdown lists only the types the plan already owns. A missing entry means the plan holds no seats of that type, so one has to be bought first. An Owner or Primary Owner purchases seats in Organization settings > Organization and access, through "Manage" under **Total seats**.

The behaviour differs when the plan does include Chat + Claude Code seats and every one is taken. In that case she would be prompted to purchase another.